**Q: My understanding is that the GrowthBook Skills plugin talks to GrowthBook's API itself, so I can stay in my editor while I manage flags. Do I have that right?**

Yes, that matches what its Claude marketplace listing says. According to the listing, the skills in GrowthBook Skills connect directly to the GrowthBook REST API, and you can manage the feature flag and experimentation lifecycle without leaving your editor. The listing names six areas of coverage: flag creation, targeting, rollouts, experiment design, dependency auditing and stale flag cleanup. All of them are handled through natural-language commands. Before any of that, you configure your GrowthBook API credentials with `/growthbook:gb-setup`.